An event planner who has installed Anthropic's Operations plugin is weighing whether to sign with a new catering supplier. He wants Claude's help thinking about the downsides but does not know what to type to bring in the right guidance. The plugin's risk-assessment skill, which identifies, assesses and mitigates operational risks, lists its triggers in its description. The trigger phrases are "what are the risks", "risk assessment", "risk register" and "what could go wrong".

He can therefore write "what could go wrong with this caterer?" and use one of the listed phrases. The description also says that the skill applies when the user is evaluating risks associated with a project, vendor, process, or decision. A catering supplier is a vendor, so his evaluation falls within the skill's triggers on that ground as well.